A billing clerk at an accounting firm raises invoices for a client, issues a credit when a customer is overcharged, and records money as it is paid. He wants to check whether a Claude plugin for Xero has tools that match these tasks before suggesting it to his manager.

Meridian Connector for Xero, which delegates client accounting work to Meridian Starter from Claude or Cowork, lists tools for this area. For invoices, they include `create-invoice`, `approve-invoice` and `download-invoice-pdf`. For credit notes, they include `create-credit-note`, `approve-credit-note` and `allocate-credit-note`. For payments, there is `create-payment`. Creating and approving appear as separate tools for both invoices and credit notes, and allocating a credit note is a tool of its own. The clerk should also know that the firm chooses read-only or read-write ledger access for each client it connects.